Working with Spanner data through natural language is the job of one of the database plugins listed for Claude. A user who wants Claude to connect to that data, and then to interact with it through requests in everyday words, can look in the Databases category of the Claude Marketplace. The plugin listed there for this purpose carries the name Spanner.